**Q: Where did `anthropic.Transport` and `anthropic.ProxiesTypes` go? Python SDK v1.**

Both exports were removed in version 1 of the Anthropic Python SDK, along with `anthropic._types.AsyncTransport` and `anthropic._types.ProxiesDict`. The top-level names were unused aliases of `httpx` types, and v1 moved its HTTP layer to `httpx2`, an API-compatible fork of `httpx` maintained by the Pydantic team. Use the `httpx2` types directly:

- For `anthropic.Transport`, use `httpx2.BaseTransport`.
- For `anthropic._types.AsyncTransport`, use `httpx2.AsyncBaseTransport`.
- For `anthropic.ProxiesTypes` and `ProxiesDict`, use `httpx2.Proxy`, or a proxy URL string.

The SDK's other re-exports, such as `anthropic.Timeout` and `anthropic.DefaultHttpxClient`, already point at `httpx2` and keep working unchanged.